Getting Claude to make a plan in Claude Code, Anthropic's terminal coding tool, could be done by saying one of three phrases: 'think', 'think harder' or 'ultrathink'. These phrases called on thinking mode. The capability came in release 0.2.44, whose entry reads: "Ask Claude to make a plan with thinking mode: just say 'think' or 'think harder' or even 'ultrathink'".